**Claude Code suggests my next prompt sometimes and stays silent other times. Bug?**

No, skipping is expected. Claude Code deliberately omits individual prompt suggestions (the next prompts it proposes after Claude replies) in a number of situations, among them:

* The prompt cache is cold, and Claude Code skips the suggestion to avoid unnecessary cost.
* The conversation's first turn has just finished. This applies in some sessions only.
* Claude's previous response ended in an error.
* You are working in plan mode.
* You are in a teammate's session of an agent team, where suggestions are skipped by default. The lead's session does show them.

That list isn't exhaustive, so a missing suggestion may have another cause, such as an account that is near or at its usage limit.